The 1-minute queryability figure for Anthropic's Compliance API Activity Feed is the documented indexing lag, not a soft recommendation. Window polling that places `created_at.lt` too near the present drops late-indexed activities silently and permanently. The loss becomes final when the lower bound, `created_at.gte`, advances past them, since no later window can return them. Security posture activities can take longer than 1 minute to become queryable.